**A code reviewer flagged our Python sandbox entrypoint for Claude Managed Agents because `AsyncAnthropic()` has no API key and `handle_item()` gets no arguments. Bug?**

Both are intentional in a self-hosted, sandbox-per-session setup, where each claimed work item gets its own container. The client carries no credential because `EnvironmentWorker`, the SDK class that executes the session's tool calls, uses the per-session work secret. `handle_item()` services one already-claimed item and reads the `ANTHROPIC_*` variables that your spawn script forwarded, `ANTHROPIC_WORK_SECRET` among them.

```python
import asyncio
from anthropic import AsyncAnthropic
from anthropic.lib.environments import EnvironmentWorker

async def main() -> None:
    async with AsyncAnthropic() as client:
        task = asyncio.create_task(
            EnvironmentWorker(client, workdir="/workspace").handle_item()
        )
        await task

asyncio.run(main())
```

Before shipping, also cancel `task` on SIGINT and SIGTERM so that a stopped container still uploads memory changes. Check the spawn script too: `ant beta:worker poll --on-work` doesn't set `ANTHROPIC_WORK_SECRET`, so the script reads it from the work-item JSON on stdin.